**The `tools` parameter on the follow-up request**

The `tools` parameter must still carry the tool schema when a Claude API request sends tool results back. This holds even when you don't expect Claude to make another tool call. Claude needs the schema to understand the tool references in the conversation history. In Python, with `get_current_datetime_schema` as the schema of the tool that was run:

```python
client.messages.create(
    model=model,
    max_tokens=1000,
    messages=messages,
    tools=[get_current_datetime_schema]
)
```